**Owner wildcards in `strictKnownMarketplaces` and `blockedMarketplaces`**

`strictKnownMarketplaces` and `blockedMarketplaces` are Claude Code managed settings, the first used for allowing plugin marketplaces and the second for blocking them. Claude Code 2.1.223, released August 6, 2026, added owner wildcard entries to both. An entry takes this form:

```
"owner/*"
```

Here `owner` stands for a GitHub organization, and the single entry covers all marketplace repositories under that organization.